**Catching downward drift in student work**

Generated classroom materials can drift downward in the intellectual work they ask of students, and the rubrics that Anthropic and Learning Commons published in the k12-teacher-skills repository include criteria built to detect that. Those criteria test whether grade-level cognitive demand is maintained. Three specific checks sit among them, titled student agency, critical thinking demanded, and grade-level access for all students. The bucket that holds them is Rigor, marked R.